A machine shop's assistant occasionally operates a desktop design program to export a drawing. The developer kept the screen-control abilities hidden until needed and expected them to appear one at a time. After a single lookup, Claude had all of them.

This is how toolsets work with the Claude API's tool search tool, available on Claude 4.5 and later models. The computer use toolset (`computer_toolset_20260801`) and the browser use toolset (`browser_toolset_20260801`) each bundle member tools, and each defers and expands as one unit. Once Claude discovers a toolset through search, every enabled member loads at the same moment.

The configuration reflects this. `defer_loading` is set per member inside the entry's `configs` object and has to resolve to the same value on all enabled members. Placing it on the toolset entry itself causes the request to be rejected.